Your Amazon S3 bucket can hold more than Sealed Safety Data in the Enterprise Frontier Safeguards beta: if it is able to receive them, Transcripts and Safety Cases can go there too. In the Claude Console the control is **Safety Case and Transcript storage**. Through the Claude Admin API, reuse the ID from `safeguards_storage` with type `external` in `inference_data_privacy.transcripts_storage`. When Anthropic needs that field in the same attach or Create Workspace request and it is absent, the error code is `transcripts_storage_required`.